# Reading status codes from a self-hosted Claude Managed Agents server

A self-hosted Claude Managed Agents server rejects or times out some requests in ways that are specific to self-hosting. This table maps those cases to a response.

| Code | Request | What to do |
| --- | --- | --- |
| `400` | Creating a cloud environment | Create a `self_hosted` environment and deploy workers for it. |
| `400` | Defining a session outcome | Describe the task in a `user.message` event. |
| `400` | Sending a `user.tool_confirmation` event with another confirmation, a message, or a tool result | Send each confirmation in its own request. |
| `400` | Updating a session to add, change, or remove a forwarded metadata key | Set the key when you create the session. |
| `404` | Calling the Messages API or another API outside Managed Agents | Use a second SDK client that calls the Claude API or your inference provider. |
| `404` | Calling Dreams | Remove the calls from your client. |
| `529` | Listing resources while the server is under load | Retry after the time in the `retry-after-ms` header. |

Two rows have conditions. The one-confirmation-per-request limit doesn't apply to sessions with async tools. The metadata rule applies to keys that your server forwards in order to get short-lived gateway tokens.

The two `404` rows look alike but end differently. Messages API calls move to another client, whereas Dreams calls are deleted, because the feature isn't available on your server.

The `529` arrives only after a wait: the server holds the list request for up to 60 seconds first. Smaller pages and fewer simultaneous requests reduce the load.